`"default_config": {"enabled": false}` turns the built-in toolset of Claude Managed Agents (beta) into an allowlist. Set on the `agent_toolset_20260401` entry, it makes "off" the baseline for every tool. Each tool you want then needs its own entry in the `configs` array with `"enabled": true`. Here the list holds `bash`, `read` and `write`:

```json
{
  "type": "agent_toolset_20260401",
  "default_config": { "enabled": false },
  "configs": [
    { "name": "bash", "enabled": true },
    { "name": "read", "enabled": true },
    { "name": "write", "enabled": true }
  ]
}
```